Anthropic's Claude Cowork deployment guide suggests first use cases for Product, HR and Marketing teams. Product drafts a PRD (product requirements document) from customer feedback and analytics, measured by time to first reviewable draft. HR drafts performance reviews from a rubric and manager notes, measured by cycle completion rate and manager time per review. Marketing goes from campaign brief to asset draft against brand guidelines, measured by concept-to-review time and rounds of revision.